**Remote Control disconnected because the signed-in account changed**

```text
Remote Control disconnected — signed-in claude.ai account or organization changed on this machine — run /remote-control to start a session for the current account, or /login to switch back, then /remote-control
```

Claude Code shows this line during a Remote Control session when you sign in to a different claude.ai account or organization on the same machine. The switch was made outside the Claude Code session, for example by running `/login` in another terminal. The local session keeps running without Remote Control.